The Meeting SDK Android runbook of the Zoom plugin for Claude gives a lifecycle order in four steps:

1. Initialize the SDK and register event handlers.
2. Authenticate the SDK session or token.
3. Join or start the meeting or webinar with role-appropriate credentials.
4. Handle in-meeting events and network/media state updates.

The runbook asks developers to confirm this order as its third preflight check.